Running both tracing options, SDK tracing and API tracing, places a Claude request's SDK spans and API spans in the same OpenTelemetry trace. A span is one step, such as a model request or a tool use. The combination has three conditions. Both setups must be done, the Admin permission is required, and the platform must be the Claude API, Claude Platform on AWS, or Claude Models on Google Cloud (Anthropic managed).